**`content_scan` in a Plugin version**

`content_scan` holds the version's content scan in the response of Create Plugin Version (`POST /v1/organizations/plugins/{plugin_id}/versions`). It is null when the version has not been scanned. In an example response it has three fields, `assessment`, `reason`, and `status`:

```json
"content_scan": {
  "assessment": "warn",
  "reason": "credential_exposure",
  "status": "completed"
}
```

The Plugins API, which includes this endpoint, is for Claude Enterprise organizations only. It is not available to Claude Platform (Claude Console) organizations or to organizations with HIPAA readiness enabled.